**Should I fake an empty `search_result` when the lookup fails?**

*My tool normally returns only search result blocks. When the index is down or finds nothing, I either raise or invent a placeholder result. Both feel wrong.*

Neither is needed. With the Claude API, a custom search tool should report a failed or empty search as a plain text block describing the outcome. In Python:

```python
from anthropic.types import TextBlockParam, ToolResultBlockParam

ToolResultBlockParam(
    type="tool_result",
    tool_use_id="toolu_01A09q90qw90lq917835lq9",
    content=[TextBlockParam(type="text", text="No results found.")],
)
```

Given this instead of a raised error, a model such as `claude-opus-5-6` explains the empty result to the user, and the conversation continues. The text block is valid here because the array holds no `search_result` blocks. Putting it beside one in the same `tool_result` would trigger a validation error.